**Q: What do the log entries look like in the research demo? I want to know what I'd be parsing.**

The Multi-Agent Research System (`research-agent` in `anthropics/claude-agent-sdk-demos`) writes two formats. `transcript.txt` is human-readable and shows the agent, the tool and then the input:

```
[RESEARCHER-1] → WebSearch
    Input: query='quantum computing 2025'
```

`tool_calls.jsonl` is the structured one and holds JSON lines. A `tool_call_start` event carries `agent_id` and `tool_name`, and a `tool_call_complete` event carries `success` and `output_size`:

```json
{"event":"tool_call_start","agent_id":"RESEARCHER-1","tool_name":"WebSearch",...}
{"event":"tool_call_complete","success":true,"output_size":15234}
```

The `...` marks an abbreviated example line. Both files are saved in `logs/session_YYYYMMDD_HHMMSS/`, and `tool_calls.jsonl` is the one to parse.